**We know "Claude Code" is banned. Is "Claude Cowork" free to use?** *Our team-collaboration plugin is built on Claude Managed Agents, and the word "cowork" describes it nicely. We'd tack "Agent" on the end if that helps.*

Neither version is available. The branding guidelines for Claude Managed Agents (beta) list "Claude Cowork" and "Claude Cowork Agent" as not allowed, alongside "Claude Code" and "Claude Code Agent", so adding "Agent" changes nothing. A partner's product should not appear to be Claude Cowork or any other Anthropic product. If you want Claude in the label, the allowed choices are "Claude Agent" (preferred for dropdown menus), "Claude" within a menu already labeled "Agents", or "{YourAgentName} Powered by Claude" when your agent has an existing name. You can also leave Claude branding out entirely.